**`{"type": "text", "text": "No results found."}` as a tool outcome**

This plain text block is an example of what a custom search tool in the Claude API should return when it fails or finds nothing. Such a tool normally returns `search_result` blocks, meaning citable text with a source and title. Describing the outcome in text, instead of raising an error, lets Claude explain the empty result to the user while the conversation continues. Search results work this way on every Claude model, including `claude-opus-5-6`.

```json
{
  "type": "tool_result",
  "tool_use_id": "toolu_01A09q90qw90lq917835lq9",
  "content": [{ "type": "text", "text": "No results found." }]
}
```